The Platform Zero Data Retention terms cover certain Claude models, and for those models a company splits its customers' ("end customers'") requests between two workspaces. Requests for eligible end customers go through a workspace with zero data retention (ZDR). Requests for the others go through a separate workspace with 30-day retention. An eligible end customer that serves Claude to its own customers can get ZDR only for internal use, so its remaining requests also go through the 30-day retention workspace.